A backend developer with a laptop and a free afternoon wants to try Claude's developer features one by one in Python, through small programs in which a single edit shows what a feature does.

"Building Blocks", a Code with Claude workshop in the `building-blocks/` folder of anthropics/cwc-workshops, is organized that way. It consists of six short Python programs written against the plain Messages API, one per Claude developer platform feature:

- code execution with the Files API
- programmatic tool calling
- tool search
- the advisor tool
- effort
- the memory tool with context editing

Each file has one line to change and run again, so that participants can follow along on a laptop. The developer can run a program, edit its one line, run it a second time and compare the two results.